**Q: Okay, so I'm a fitness coach and I keep hearing about Virale. What does it actually do for an Instagram post?**

Virale is ChatPlace's content agent, built with Claude Code. According to Anthropic's case study, it begins by scanning live Instagram data in your niche, language and country to find what's performing that week. It then runs the full production sequence in one conversation: niche research, script writing, cover image generation, chatbot creation and publication to Instagram. That workflow used to require five separate tools and several hours, and it now runs from a single chat thread.